Two token claims do not vary by vendor when SPIFFE workloads authenticate to the Claude API through Anthropic's Workload Identity Federation. The audience, `aud`, is provided by the caller at fetch time because the SPIFFE Workload API demands it. The subject, `sub`, is fixed by specification to the workload's stable URI, shaped `spiffe://<trust-domain>/<path>`. That URI is the SPIFFE ID, and the signed JSON Web Token that carries it is the JWT-SVID, which SPIRE hands out on request over the Workload API.